A chief of staff must decide who should be in charge of a planning agent that several departments will use. Anthropic's article on Asana's human-agent teams, dated September 29, 2026, recommends matching editors to expertise: the team that owns the standard the agent applies, such as planning conventions or brand voice, should own or administer the agent. It also advises finding subject matter experts inside the business who can help build the team's agents, while everyone else gives feedback on tasks without being able to rewrite the agent. The third recommendation is to build memory during the work, since feedback can improve an agent over time. In practice, that means asking the agent to remember decisions worth keeping and to delete ones that are no longer relevant or true.